**Asking Apple to refund a Claude subscription and tracking the request**

A refund on a plan paid for in Claude for iOS has to be requested from Apple, using the same Apple Account that made the purchase. Once signed in, open "I'd like to" and pick "Request a refund." Give a reason, press "Next," choose the Claude subscription, and finish with "Submit." The decision is Apple's, and it will notify you of the outcome. Cancel separately to avoid future charges. Both the submission and later status checks, available at any time, happen at reportaproblem.apple.com.